**Does that "Pedagogy mode" line from the client-letter skill only show up in teach mode?**

No, it is required in every posture. The `client-letter` skill in the legal-clinic plugin of anthropics/claude-for-legal has three pedagogy postures, `assist`, `guide` and `teach`, which set how drafting is split between student and skill. Whichever one is active, the skill tells Claude that the output always includes this statement:

```
**Pedagogy mode: [assist/guide/teach]** — set by your supervisor's guide. This means I [description of what the student did vs what the skill did].
```

The line names the active mode and attributes it to the supervisor's guide. The final bracket is filled with an account of which work the student did and which the skill did.